**`TUNNEL_ID`, `TUNNEL_DOMAIN`, `PROXY_IMAGE` and `TUNNEL_CLIENT_IMAGE`**

These four variables make up `.env` on a Docker Compose host added to a Claude Enterprise MCP tunnel. Their values come from the `.env` of the first host, the one set up first. Both images are referenced by digest.

```bash
TUNNEL_ID=tnl_01...
TUNNEL_DOMAIN=abc123.tunnel.anthropic.com
PROXY_IMAGE=us-docker.pkg.dev/anthropic-public-registry/images/tunnel-gateway@<gateway-digest>
TUNNEL_CLIENT_IMAGE=us-docker.pkg.dev/anthropic-public-registry/images/tunnel-client@<client-digest>
```

Warning: when the host already runs a tunnel stack from a directory named `mcp-tunnel`, pick another install name. Reusing the name replaces that stack's containers and can overwrite its files.